**nano-banana-2 reference count in QuickDesign**

nano-banana-2, the image edit model used through `quickdesign image generate --model nano-banana-2`, handles several reference images at once, but not without limit. The QuickDesign skill in anthropics/claude-plugins-community reports that up to about 5 references is well supported. Past that count, the model starts dropping subtle ones. The skill therefore advises choosing the most informative angles of the subject when more photos are available than the model handles well.